Shopping by Supraise is a Claude plugin in which every product shown links to its own page on Supraise. On that page the user picks the size or colour. Four ways to pay are offered there: a card, Apple Pay, Google Pay, or the user's gift wallet.